**Turning on SSH sessions in the Claude desktop app behind a gateway**

SSH sessions don't work out of the box when the Claude desktop app is configured for an LLM gateway (a proxy that an organization runs in front of the model provider). Two conditions must be met before connecting. First, the app has to be Claude Desktop v1.40609.0 or newer. Second, because the feature starts disabled, the user or an administrator must name the permitted hosts. That list belongs in the third-party inference configuration, under the `sshHostAllowlist` key.